**Call order when configuring a Zoom RTMS SDK client**

Video first, audio second, join last: that is the order the Zoom plugin's RTMS troubleshooting guide prescribes for setting up a Zoom RTMS SDK client.

```javascript
client.setVideoParams({ codec: 7, fps: 25 });
client.setAudioParams({ codec: 4, sampleRate: 3 });
client.join(payload);
```

The ordering is a workaround for what the guide calls an SDK bug. If the audio configuration comes earlier, the video configuration that follows it is ignored. The visible symptom is that `setVideoParams` has no effect after a prior call to `setAudioParams`.